Priyanka, an engineer at a Claude Enterprise organization, is writing a function that reports who is in a given access group. Her first draft puts the group's display name, "Data Science", into the URL, and she is unsure what actually belongs there.

For the List RBAC Group Members endpoint of the Claude API, the group is identified by its ID. The endpoint has exactly one path parameter, `rbac_group_id`, a string holding the ID of the RBAC Group whose members she wants:

```
GET /v1/organizations/rbac_groups/{rbac_group_id}/members
```

An example group ID is `rbac_group_012rppKaSVsmTo6NqRDXQXNF`. Her function should therefore accept the ID and insert it between `rbac_groups/` and `/members`. The paging options, `limit` and `page`, are optional query parameters and do not go in the path. The RBAC Groups API works for Claude Enterprise organizations only.